**Verify authorization first, then analyze behavior**

Payments initiated by agents raise a question ahead of fraud patterns: did a user authorize this one? The Claude Cookbook's fraud-review agent on Claude Managed Agents answers it first by checking the payment's AP2 (Agent Payments Protocol) mandate. The verdict covers whether the mandate is valid, whether its constraints are satisfied, and double-spend. MongoDB keeps the signed mandates and receipts next to the transactions, and the ES256 JWT details are hidden inside `ap2_mandates.py`, so knowing the protocol is not required. The agent simply calls the `verify_mandates` tool.